**Dictation in Claude's Office add-ins**

Dictation in Claude for M365 turns a user's audio into text. It is available only when users sign in with a Claude account and inference goes to `api.anthropic.com`. The add-in sends the user's Claude access token and streams the user's audio over a WebSocket connection to `pivot.claude.ai`. That domain forwards the token and the audio to Anthropic's transcription service and returns the transcribed text.